`inferenceBedrockBearerToken` is a string key in Claude Desktop on 3P (third-party inference), available since version 1.2581.0. It holds a static bearer token that the app uses for inference on Amazon Bedrock, and it corresponds to the **AWS bearer token** field in the in-app configuration window. It comes with a caution: for providers that support profile credentials or helper-script credentials, those are preferred over a static token.